**Q: Run vs. session in an always-on agent: what's the difference?**

In Anthropic's guide "Building always-on agents," a run is one period of work. The agent receives an event, completes its task, saves information about what happened, and then goes back to sleep. A session is the transcript of messages and tool calls, and a run does its work inside a session. The two are not always one-to-one: an event that continues earlier work, such as a reply from the user, resumes an existing session, while any other event starts a new session.